A smart-building assistant has a custom tool that scans every floor's devices and answers with `tool_reference` blocks. The scan is slow, so the developer plans to reply "scan started" immediately and pass the blocks along a few minutes later.

The plan runs into the one content exception in async tools on the Claude API. Async tools, available on models that support them, let an application answer a call with a running result (`"status": "running"`) and follow up with late results. Both kinds accept the same `content` as any other `tool_result` block, apart from `tool_reference` blocks, which neither may contain.

So this scan call should be handled the ordinary way. The application lets the tool finish and then sends the `tool_reference` blocks in one final result, which is also the call's first result. Since async is chosen per call, the assistant's other slow custom tool calls can still get running results.